Adaptive thinking is a Claude API thinking mode in which Claude decides dynamically when to reason and how much. It is the recommended mode for Claude 4.6+ models and the one to use on Fable 5/5.1/5.2, Mythos 5/5.1/5.2, Opus 4.6+ and Sonnet 4.6+. Developers pair it with the `effort` parameter to control the balance between cost and quality. In the Anthropic Go SDK it is selected through the `OfAdaptive` variant of `anthropic.ThinkingConfigParamUnion`.